Supermetrics tested Claude on its hardest internal problems first, holding itself to the accuracy standard that it set for customer use. The hardest was its own monolith, a code base made of years of accumulated code for realtime data crunching. CTO Duleepa Wijayawardhana said, "We can now use Claude against a very custom monolith with a fair amount of accuracy." Anthropic's case study lists Claude Sonnet 5 and Opus 5 as the models Supermetrics accessed at the time.